An engineer at a weather-analytics company inherited a Kubernetes deployment of self-hosted Claude Managed Agents. He wants to test a database backup by loading it into a second database from his workstation, but he doesn't know the database name, the role, or which connection details to use.

The answer is in the server values file. Look at `migrate.database.url` first. If that isn't set, use `database.url`. The connection string names the `<database>` and `<role>` that the test commands need.

Adjust the string before using it:

- Leave out any password, because the load command prompts for it.
- Point any certificate path at a copy of the certificate on the machine that runs the command.

For the load itself, he also changes the database in the string to `<database>_restored`, the second database created for the test.